**Showing progress before an event is complete**

Customers of a travel agency stare at an empty chat window until the agent's whole answer appears. Daniel, the front-end developer, has covered the wait with a spinner. The agent runs on Claude Managed Agents (beta) on Amazon Bedrock, and his backend reads the Stream Session Thread Events endpoint.

The optional `event_deltas[]` query parameter addresses the wait. When it is set, that connection also receives streaming deltas, `event_start` and `event_delta`, while an event is being produced and before the event itself arrives:

```http
GET /anthropic/v1/sessions/{session_id}/threads/{thread_id}/stream?event_deltas[]=agent.message
```

These deltas are best-effort, so Daniel treats them as a preview only. The final event, when it is produced, carries the complete content, and he replaces the preview with it. If a model request ends early through an error or interrupt, no final event comes, and `span.model_request_end` closes the preview.